`validate_query` is a tool of the tres-mcp MCP server that the tres-report-create skill, in the TRES Finance plugin for Claude Code, tells Claude to run before executing a trigger for a new report. It catches argument, type and selection mistakes without creating a junk report. The skill pairs this with a start-minimal rule: trigger with only the export parameters first, and let the error messages show which extra filter the report generator requires.